Routine prompts for the claude-tag-oncall plugin, which gives @Claude oncall skills in Slack, are recurring instructions that can be short because the skills fill in the detail. Two examples from the plugin's README, one for the rotation handoff and one for a morning sweep:

```
Every <rotation change, e.g. Monday 09:00 <timezone>>, run the oncall
handoff for this channel's rotation and post the report in a new thread.
```

```
Each weekday morning, list alerts in this channel from the last 24 hours that nobody replied to,
with a one-line triage each.
```